To get rid of a scheduled task that is still running after its project was deleted, ask the user who owns the task to delete it in claude.ai. The situation arises in Claude Enterprise organizations because deleting a project in the new projects experience ends only some of its scheduled tasks; the rest can continue. That partial result comes from the Delete project endpoint of the Compliance API.